**Three kinds of Developer API key on Claude Platform**

A Developer API key is a secret that you create in the Claude Console and send with every request that calls Claude. It fits tools that require a key and servers that have no identity provider available. An Admin API key is a different credential, one that manages an organization. Claude Platform also has authentication methods that involve no key, so some workloads never need one.

The type of a Developer API key comes from one setting in the creation dialog, **Linked account**. Picking yourself yields a personal key, picking a service account yields a service account key, and picking **Not linked** yields a legacy workspace key. The type fixes whom the key acts as, where it works, and what ends it.

| Type | Acts as | Works in | Stops working when |
| --- | --- | --- | --- |
| Personal key | You, with your roles | One workspace, or the workspaces where your role allows API use | You leave the organization or are removed from it |
| Service account key | A service account | One workspace, or the workspaces where the service account's role allows API use | The service account is archived |
| Workspace key (legacy) | No one | The workspace it was created in | That workspace is archived |

The first two types are bound to an identity, which means that neither can outlive the person or service account that owns it. A workspace key has no such owner and is a legacy type. New integrations should be built on a personal key or a service account key.